Sometimes a task in Claude Code involves an outside service or tool that Claude's built-in capabilities don't cover. The way to add that custom functionality is to connect a server that offers the needed tool, resource or integration. Such servers are called MCP servers, and the protocol that links Claude Code to them, and through them to external services, is the Model Context Protocol.